**Headers of Stream Session Thread Events**

Stream Session Thread Events, the beta Managed Agents endpoint `GET /v1/sessions/{session_id}/threads/{thread_id}/stream` in the Claude API, accepts three headers, each marked optional:

- `anthropic-version`, a string
- `anthropic-beta`, an array of `AnthropicBeta`
- `anthropic-workspace-id`, a string

Example requests set `anthropic-version: 2026-10-21` and `anthropic-beta: managed-agents-2026-04-01`. The example for Claude Platform on AWS also sends `anthropic-workspace-id`.